Which numbers should you divide by to express a point from Claude as a fraction of the image? The divisors are the width and height of the resized image that Claude processed, because the Claude API's pixel coordinates refer to that image: x over the resized width, y over the resized height, each giving a value in [0, 1]. Those two numbers can be recomputed in Python from your upload's dimensions with `resized_size`. Pass the limits of the called model's resolution tier (1568 and 1568 for standard, 2576 and 4784 for high-resolution).

```python
import math


def count_image_tokens(width: int, height: int) -> int:
    return math.ceil(width / 28) * math.ceil(height / 28)


def resized_size(
    width: int,
    height: int,
    max_edge: int = 1568,
    max_tokens: int = 1568,
) -> tuple[int, int]:
    def fits(w: int, h: int) -> bool:
        return (
            math.ceil(w / 28) * 28 <= max_edge
            and math.ceil(h / 28) * 28 <= max_edge
            and count_image_tokens(w, h) <= max_tokens
        )

    if fits(width, height):
        return (width, height)
    if height > width:
        resized_h, resized_w = resized_size(height, width, max_edge, max_tokens)
        return (resized_w, resized_h)

    aspect_ratio = width / height
    lo, hi = 1, width
    while lo + 1 < hi:
        mid = (lo + hi) // 2
        if fits(mid, max(round(mid / aspect_ratio), 1)):
            lo = mid
        else:
            hi = mid
    return (lo, max(round(lo / aspect_ratio), 1))


def normalize(x, y, upload_w, upload_h, max_edge=1568, max_tokens=1568):
    resized_w, resized_h = resized_size(upload_w, upload_h, max_edge, max_tokens)
    return (x / resized_w, y / resized_h)
```